The text editor tool workflow on the Claude API ends with analysis and explanation. Once the files have been examined and possibly edited, a supported model such as claude-opus-5-6 provides a complete account of what it found and what changes it made. The word "possibly" matters for application design: providing the tool does not guarantee an edit, because an exchange may consist of Claude examining the files and nothing more.